**What host do I send the request to when retrieving a Managed Agents memory store on Amazon Bedrock? Is it one global URL?**

Anthropic's example uses a regional AWS host: `https://bedrock.$AWS_REGION.amazonaws.com`, where `$AWS_REGION` is a shell variable holding your AWS Region. After the host comes the path `/anthropic/v1/memory_stores/$MEMORY_STORE_ID`, in which `$MEMORY_STORE_ID` is the store's `memstore_...` ID. Together they form the URL for the beta Retrieve a Memory Store endpoint:

```
https://bedrock.$AWS_REGION.amazonaws.com/anthropic/v1/memory_stores/$MEMORY_STORE_ID
```

The same `$AWS_REGION` value shows up again in the example's curl signing option, `--aws-sigv4 "aws:amz:$AWS_REGION:bedrock"`. The HTTP method for this URL is `GET`.